**Design note: request logging across Anthropic SDK services**

*Goal.* Log the traffic that several services send through Anthropic SDK clients. Some services call the Messages API, one calls the Managed Agents API, and several use their own HTTP client.

*Decision.* Put the logging in SDK middleware, the hook that runs code before a request is sent and after its response is received.

*Platform coverage.* For the Messages API, middleware is available with all models on all seven platforms: Microsoft Foundry, Amazon Bedrock, Amazon Bedrock (bedrock-runtime), Claude Platform on AWS, the Claude API, and both the Google managed and Anthropic managed forms of Claude Models on Google Cloud. A Messages API service can move among them and keep its logger.

*Custom HTTP clients.* The services set these at client creation: `fetch` in TypeScript, `option.WithHTTPClient()` in Go, `ClientOptions.builder().httpClient()` in Java, `http_client` in Python, `HttpClient` in C#, and `requestOptions: ['transporter' => $httpClient]` in PHP. None of these settings skips middleware. The HTTP client gets the request after the outbound code of all middleware has run, so the logger still sees it.

*Limits for the Managed Agents service.* Middleware support for Managed Agents is a beta, covering all models, on the Claude API, Claude Platform on AWS, and Claude Models on Google Cloud (Anthropic managed). On Amazon Bedrock, Amazon Bedrock (bedrock-runtime), Microsoft Foundry, and Claude Models on Google Cloud (Google managed), only the Messages API is listed as supported. Scope is limited too: the log will contain the SDK client's calls to the Managed Agents API, and it will lack the model calls made within the agent's loop, which middleware does not see.